An artifact you no longer want others to view needs its sharing switched off before your personal Claude account moves into a Team or Enterprise organization, since you lose control of that setting when the account closes. Most links of the "anyone who has the link" kind break during migration, but a few may survive. The underlying artifact can come along separately as a private copy in your organization workspace.